**What improves when Claude can observe its actions**

Developers usually want a Claude agent to judge how much work remains, to catch and fix unexpected results, to verify output before calling a task finished, and to change course in response to what it sees. These abilities are called progress tracking, error handling, quality assurance and adaptive behavior. All four improve when Claude can observe the results of its actions, a practice named environment inspection.